An online coding school keeps its assistant's instructions, model name and tool list in a constants file, and three services each carry a slightly different copy. The team wants one stored definition that every student conversation can point to.

In Claude Managed Agents that definition is the agent: a persisted, versioned object created through the beta namespace of the SDK. The name, the model, the system prompt and the tools are all set on it. In TypeScript the call looks like this:

```ts
const agent = await client.beta.agents.create({
  name: "Coding Assistant",
  model: "claude-opus-5-6",
  system: "You are a helpful coding agent.",
  tools: [
    {
      type: "agent_toolset_20260401",
      default_config: { permission_policy: { type: "auto" } },
    },
  ],
});
```

The returned object has `agent.id` and `agent.version`. Each service then starts sessions, the stateful interactions that do the actual work, by referring to `agent.id`, so none of them needs to repeat the model or the prompt.